# Self-test: diagnosing Claude Tag API errors

These exercises cover the Claude Tag API, a beta for Claude Enterprise organizations.

**1. You call the API through an SDK or the `ant` CLI. What comes before any debugging?**
Install the latest version of the SDK or CLI.

**2. Where do you look first in a failed response?**
Errors use the standard Claude API error shape. When a status has several causes, the body can hold `error.details.error_code`, which you look up. Without a code, the HTTP status guides the fix.

**3. A read returns `404` with no code. Which request isolates the cause, and why that one?**
List your workspaces with no filter, keeping the key and headers the same. The request names no resource, so no ID can be at fault. A `200` means that an ID in the original path, body or query wasn't found, isn't your organization's, or belongs to an Enterprise Grid workspace that isn't set up yet. A `404` means that the beta header is missing or the API isn't enabled. Fix any other status first.

**4. A saved workspace ID returns `404`, and listing workspaces returns `401`. Should you delete the saved ID?**
No. The ID might still be valid, so keep it and fix the `401`. If listing succeeds, the resource was removed or got another ID. Look a workspace up in the list, and find a channel by Slack's own IDs.

**5. A plugins request returns `400` with no code. What now?**
Correct what the message names. The input is invalid, or the operation doesn't apply to this channel, workspace, Bundle or organization. An unknown field is invalid, and so is an added entry that isn't a plugin ID.

**6. How long do you wait after a `429`?**
The number of seconds in `retry-after`. Your organization exceeded a rate limit, or Slack limited a setup request's channel lookup.